**Comparison: three kinds of Claude skill**

Anthropic's "The Complete Guide to Building Skills for Claude" reports that Anthropic has observed three common use case categories for skills. A skill is a folder whose main file, SKILL.md, holds instructions for Claude. MCP servers, mentioned below, give Claude access to external tools.

| | Document & asset creation | Workflow automation | MCP enhancement |
|---|---|---|---|
| Purpose | Consistent, high-quality output: documents, presentations, apps, designs, code | Multi-step processes that benefit from consistent methodology, including coordination across multiple MCP servers | Workflow guidance that enhances the tool access an MCP server provides |
| Real example | frontend-design | skill-creator | sentry-code-review, from Sentry |

The techniques differ by category. Document and asset skills embed style guides and brand standards, supply template structures and apply quality checklists before finalizing. They require no external tools because they use Claude's built-in capabilities. The frontend-design skill creates "distinctive, production-grade frontend interfaces with high design quality", and the guide also points to skills for docx, pptx, xlsx and ppt.

Workflow automation skills rely on step-by-step workflows with validation gates, templates for common structures, built-in review and improvement suggestions, and iterative refinement loops. The skill-creator skill is an interactive guide that takes the user through use case definition, frontmatter generation, instruction writing and validation.

MCP enhancement skills coordinate multiple MCP calls in sequence, embed domain expertise, provide context that users would otherwise need to specify, and handle errors for common MCP issues. Sentry's skill is described as one that "automatically analyzes and fixes detected bugs in GitHub Pull Requests using Sentry's error monitoring data via their MCP server."